**Q: One of my users is in two groups, and each group has its own permission policy in the Enterprise Admin Console. Which policy wins?**

The ranking decides it, one setting at a time. In the Enterprise Admin Console for Claude Desktop 3P, permission policies are ranked in the order shown under **Organization settings > People > Permission policies**, and you drag them to reorder. For most settings, the user gets the value from the highest-ranked of their policies that sets it. When none of their policies sets it, the organization-wide value applies. A lower-ranked policy therefore still counts for a setting that the higher ones leave alone. Several settings follow their own rules instead, including the connection, model settings, managed MCP servers, and plugin marketplaces.